A communications officer asks Claude to produce a link so that a coworker can open a draft, and later to put a finished page live on the intranet site. Claude has tools for neither, although it reads her files without trouble.

These abilities come from the **Optional tools** field of the Microsoft 365 connector for Claude Desktop. On the **Microsoft 365** card of the Claude for Government Config page, an administrator can select **SharePoint lists and page publishing**, **Sharing links**, or both. Each is off by default and needs Claude Desktop 19.9903.0 or later. Tools that make changes also need a write permission selected under **Access** and approved on the Microsoft Entra app registration. For her two requests that permission is `Files.ReadWrite.All`, which covers creating sharing links for people in the Microsoft tenant and publishing pages on SharePoint sites.